`--timeout 30m` is the flag to add to the server chart upgrade of self-hosted Claude Managed Agents on Kubernetes when the database is larger than a few gigabytes. It makes Helm wait for the database migration. Run from the new archive's top directory, the command then reads:

```bash
helm upgrade cma-server kubernetes/server/chart --namespace cma-server -f cma-server-values.yaml --wait --timeout 30m
```

Smaller databases use the same command without the flag. With autoscaling, this usual upgrade doesn't start stopped servers, and a separate procedure applies.